# Python and TypeScript side by side in the run1-toml rulebook

The Translation Rulebook at examples/run1-toml/RULEBOOK.md in anthropics/code-migration-kit-with-claude-code fixes one canonical TypeScript form for each Python construct in toml 0.10.2 that has no direct equivalent.

| Python | TypeScript |
|---|---|
| dict | `Record<string, TomlValue>` as a plain object |
| None in data | null, never undefined in data structures |
| optional parameter =None | `param?: T` |
| str/unicode | string |
| int and float | number |
| isinstance(x, T) chains | typeof / instanceof narrowing in the same order |
| datetime/date/time and TomlTz | TomlDateTime, TomlDate, TomlTime in tz.ts |

Several rows carry conditions. Since JS preserves insertion order, the OrderedDict variant in ordered.py turns into a no-op shim, yet it is still ported 1:1 with a comment. A TOML integer beyond Number.MAX_SAFE_INTEGER is translated as number and flagged with a TODO(port) marker.

The date classes store their components plus the raw offset string and produce output through toISOString(). JS Date is ruled out as the data model for two stated reasons: mutability and millisecond precision loss.

Python's TomlDecodeError(msg, doc, pos) keeps the same fields and the same construction sites:

```ts
class TomlDecodeError extends Error {doc: string; pos: number; lineno: number; colno: number}
```

For file input the TypeScript side is narrower than the Python side. The ported load() takes a string path or an array of paths only. A file-like object gets a TODO(port) marker and a thrown TypeError, because the parity scenarios, which check the port's behavior against Python's, do not exercise that input.